A fifth-grade teacher whose class fell behind in the fall wants to check a lesson's fit in a minute or two, before any handouts exist.

The quick draft in Anthropic's `k12-lesson-plan-creation` skill is a chat preview with fixed contents. Claude shows:

- one line giving the grade, topic and anchor standard, as its code plus a gist of ten words or fewer;
- a summary of at most 3 sentences;
- one bullet per phase, with its name, minutes and one line on what happens;
- the actual tasks students will do, at a glance;
- the prerequisite skills or key vocabulary the lesson assumes;
- the exit ticket.

The prerequisites item serves this teacher directly, since its purpose is to let her catch a mismatch with where her class is. Phases, tasks, tiers and sections in the draft carry the same names that the finished plan will use.